Runway Agent, launched in June to make high-quality media available to anyone, now occupies a central place in Runway's product. Anthropic's customer story on Runway reports two things about that position. The agent is where new users land, and it is where most creation on Runway happens. Runway Agent runs on Claude, which reads a user's brief and plans the piece, while skills written by Runway's Technical Artists direct the decisions along the way.